Can a Claude Tag Bundle get read-only access to a whole GitHub organization through one wildcard entry? It can't, and read-only access to a GitHub Enterprise repository can't be listed either. In the Claude Tag API (beta, limited to Claude Enterprise organizations), the forms `owner/*`, `host/owner/*`, and `host/owner/repo` work only in the write access list. Each read-only entry has to be written as `owner/repo`, one github.com repository per entry, in the `read_only_repositories` field.